Who is a governed request attributed to? The answer comes as an object whose `type` is `"user"` and which holds an `id`, an `email_address`, and `groups`. A server can't rely on any of the three being filled in, because each may be null. When present, the `id` looks like `user_01AbCd...` and doesn't change from one request to the next for a given account. This object is `actor`, a field of the prompt frame that Inference hooks send to an AI security server in Claude Enterprise organizations, the only ones with the feature.